A property-maintenance firm schedules repair crews with agents on a self-hosted Managed Agents server. Its database administrator created the tables under one role while the servers connect under another. After an upgrade, the console still offers no review of risky sessions, and the startup log says `lacks privileges`.

Risk detection needs the servers' database role to have privileges on the new tables. The log text `could not be checked` points to the same problem.

On Kubernetes, set `migrate.grantTo` in your values file to that role's name, then apply the change.

This firm runs migrations by hand, so the steps differ:

1. Set `CMA_STORE__MIGRATE_GRANT_TO` to the servers' role.
2. Run `cma-server migrate` as the role that owns the tables.
3. Restart the servers.

The variable names the role receiving privileges, while the command itself runs as the table owner.